Which SDK release should a project pick for the Anthropic-run Claude API on Google Cloud? The latest one, in every language. Two cautions come with that choice. First, the clients for Claude Models on Google Cloud (Anthropic managed) have beta status. Second, certain requests that older code produces get rejected once the project is on a newest major version, because those versions send API version `2026-10-21`.